A chief technology officer planning next year's tooling wonders whether AI that writes code on its own will make her team's familiar programming environment obsolete. JetBrains, a maker of integrated development environments (IDEs), does not describe it that way. According to Anthropic's customer case study, JetBrains sees autonomous coding agents as a new AI tool that complements the traditional IDE and can increase end-to-end developer productivity. Andrew Zakonov, a product leader of JetBrains' Junie coding agent, gave the company's expectation: "We believe coding agents will open two doors. First, they multiply development speed and improve code quality. Second, they make coding more pleasant and fun by helping developers find better creative solutions." She should treat this as JetBrains' stated belief about the future rather than a measured result.